aws-onboarding is a skill in the Eon plugin for Claude. It guides users through connecting their AWS source accounts to the Eon platform. The steps that it covers include viewing existing connections, deploying the Eon CloudFormation stack to provision the IAM role, and registering that role. It is one of five skills in the plugin, which exposes Eon's tools for multi-cloud backup, recovery, inventory, and onboarding.